**Q: After the configuration audit finishes, I figure it passes a handoff file to some stage 4 of the attack-surface pipeline. Where do I find it?**

There is no handoff and no later stage. The Configuration Interaction Audit is stage 3 and the last stage of the attack-surface-analysis pipeline in the Claude Security plugin for Claude Code. It writes `findings/` and `inventory.md` in the layout that the skill's SKILL.md gives, on local disk only. Claude then gives the stage's report as its final message. That report is meant to stand alone, and it closes the pipeline.